Before writing code that splits a Zoom Team Chat user or bot identifier into parts, a developer should check whether Zoom explicitly documents the format that is needed. If Zoom does not, the structure should be left unparsed. This condition applies to JIDs, the identifiers for users and bots in Team Chat, and it is one of the practical tips in "JID Formats (Quick Guide)", part of the team-chat skill in the partner-built Zoom plugin for Claude.